**I saw `request_uri_parameter_supported: false` in the discovery document for signing in with Claude. Guess that rules out PAR?**

It doesn't. Pushed authorization requests (PAR), where you send the authorization parameters in a request body to the PAR endpoint, work with signing in with Claude (beta). The flag is `false` for a different reason: `auth.claude.com` won't fetch an authorization request from a URL that you host yourself.

For PAR, send the request to `https://auth.claude.com/v1/oauth/par`, take the `request_uri` value that the endpoint returns, and place it in the authorization URL. That is the only situation in which `request_uri` belongs in your request. With a standard authorization request, where the parameters travel in the query string, you don't send it.